**Kept turns have stale thinking after my own summary. Fix?**

You have two options on Claude models with preserved thinking, and they apply equally after a cut or after pausing at threshold compaction. First, delete the `thinking` and `redacted_thinking` blocks from those turns and leave their other blocks in place. Second, have the Claude API drop blocks that fail the prefix check (its comparison of thinking against the originating conversation). Send this on every request that includes those turns, with the `thinking-binding-controls-2026-08-01` beta header:

```python
thinking = {
    "type": "adaptive",
    "block_binding": {"prefix_mismatch_behavior": "drop_block"},
}
```

Neither option rescues the reasoning. Claude reads those turns without that thinking, and output tokens can increase. On Claude Sonnet 5.5 and Claude Haiku 5.5, `block_binding` works only with adaptive thinking.